**Questions from a mobile subscriber about Claude usage credits**

*I pay for Claude Pro through the Play Store. Can I use usage credits?*
Yes. Usage credits, which keep Claude working at pay-as-you-go rates after the included limits of a Pro, Max, or Ultra plan are used up, can be bought in the Claude mobile app where in-app purchases are available. This holds for App Store subscriptions as well. The app also lets you set a spend limit.

*Can the app refill my balance automatically?*
No. Auto-reload, which buys more credits when the balance drops below your chosen threshold, is a web-only feature.

*How long will my credits last?*
That depends on the purchase date. Anything purchased before December 7, 2026 has no expiration. Purchases from that date onward generally expire after 12 months, so credits bought in February 2027 would generally lapse in February 2028. Certain jurisdictions have different dates. The Usage page in Settings lists yours, and Anthropic emails you before purchased credits expire.

*How do I tell how much I have spent?*
Open Settings > Usage. It tracks consumption as it happens, totals your usage credit costs for the month so far, and keeps a history of past usage. Credit consumption is distinguished from the plan's included usage.

*I might delete my account later. What happens to the leftover balance?*
It is forfeited and is not refunded, so use the remaining credits before deleting the account.